**The call went through: is the feature covered for PHI?**

Getting a normal response from the Claude API doesn't answer that question. A feature can fall outside an organization's Business Associate Agreement (BAA) and still work when called, so success must never be treated as a sign that protected health information (PHI) is covered. Confirm coverage in the HIPAA Implementation Guide before any PHI is sent. The request succeeds because a zero data retention (ZDR) arrangement doesn't block features that the BAA doesn't cover.